**Tool servers missing from a two-repository session**

Kofi, a site reliability engineer, keeps his team's MCP server definitions in a committed `.mcp.json`. They had always been there in his Claude Code cloud sessions. One morning he started a session with both the service repo and the infrastructure repo, and the servers were gone.

A repository's `.mcp.json` is part of the clone that a cloud session starts from, and Claude Code finds it from the session's working directory. Its servers are available if the session started with one repository and none was added since. Kofi's session didn't meet that condition, so he starts a new one with only the repo that holds `.mcp.json`.

A single repository isn't enough in every case. Claude Tag sessions, cloud threads in a project, PR Steward sessions and Approvals classifier runs are exceptions.